An automated smoke test fires a sample prompt at every new environment that a grant-writing software company creates. The pipeline is about to do the same for the Claude Platform workspace that will carry nonprofit customers' traffic, although no customer has been set up yet.

For a company offering Enterprise Frontier Safeguards (EFS) to its customers, that test should be held back. Test requests are sent only after Anthropic approves the company's first user profile. There are two routes to the approval: onboard the first customer, or use one user profile for the whole application. The Claude Console can request approval of a whole-application profile, so a company taking that route creates the workspace in the Console. The developer should pause the smoke test for this workspace and run it once the first profile is approved.